The backend of a plant-identification app reaches Claude through two clouds: Amazon Bedrock for one deployment and Claude Models on Google Cloud (Google managed) for the other. Its developer wants a single size check before sending and needs a number that is safe for both.

Both of these are partner-operated platforms, and partner-operated platforms set their own request size limits rather than using those of the first-party Claude API. Amazon Bedrock limits requests to 20 MB. Claude Models on Google Cloud (Google managed) limits them to 30 MB. A shared check therefore has to use the lower figure, 20 MB, or the app can keep one threshold per platform: 20 MB for Bedrock and 30 MB for the Google-managed platform. Each platform's own documentation holds the current value, so the developer should confirm both numbers there.